**We have a nightly summarization job on the Claude API with no tests, while our eval targets a different endpoint. Which cost changes can that job get?**

The eval you have cannot validate anything on a path it never exercises, so the answer depends on the kind of change.

Free wins, such as prompt caching or token hygiene, lower cost without lowering output quality. You can apply one to the nightly job and measure it on cost only, stating clearly that quality was not measured.

Tradeoff levers are effort, budgets and model choice, which exchange cost for intelligence. On an uncovered path these stay as unapplied proposals. Building a small eval from that job's own requests is the way to clear them.